**No extra quota to set up for decks, designs, and docs**

An admin rolling out slide decks, designs, or docs on a Claude Team or Enterprise plan doesn't need to allocate a dedicated quota for them. One set of per-user limits covers this work and the rest of Claude, so a user's Claude Code activity and their deck building count against the same total. This holds for all Claude artifacts.